**Writing a note for our Primary Owner, who has to archive a Claude Enterprise MCP tunnel. What exactly should she click?**

Send her to **Organization settings > Tunnels** in claude.ai (https://claude.ai/admin-settings/tunnels) to open the tunnel's page, then give her two tasks in order:

1. Under **Connect tokens** and **Setup tokens**, open each token's three-dot menu and select **Revoke**.
2. Open the three-dot menu at the top of the page and select **Archive**.

The first task is needed because archiving doesn't revoke tokens. Include a warning in the note: archiving is permanent and disconnects the tunnel's clusters and hosts. An Owner or a Primary Owner can do this, and it should happen after the connectors are removed and the tunnel stack is stopped on every install.